Before shipping a cheaper setup for a Claude-powered product-catalog tagger, a developer plans one last eval run and intends to decide afterwards whether the results look good enough.

In an eval-driven cost-reduction search, the criteria come first. The last run is the joint confirm of model, prompt and effort together, and it is judged against three adoption gates registered before it fires:

1. **Quality band:** the held-out score stays within a named band of the incumbent, the current configuration.
2. **Cost margin:** the candidate is strictly cheaper beyond a registered margin, at the stated pricing basis.
3. **Mechanism:** the predicted mechanism appears in the measurements. An edit meant to remove duplicate lookups must show fewer tool calls, for example.

All three must pass. The developer writes down the band, margin and mechanism, then runs the confirm at n>=3, using held-out cases if any exist.